To learn where a piece of legal work stands, a user needs three details: whether the task is in progress, which step is holding it, and who is taking part. Claude can surface all three for an in-house legal team when it is connected through the Chamelio connector, which Chamelio lists on the Claude marketplace.